# Worked Example: Analyzing and Tracking an Acquisition

An analyst is asked to evaluate a deal in which a company called Acquirer buys a company called Target. She uses the Investment Banking Plugin, a set of productivity tools for equity research, valuation, presentations and deal materials. It lives at `plugins/vertical-plugins/investment-banking` in anthropics/financial-services, Anthropic's GitHub repository of financial-services agents, skills and data connectors.

There are two ways to install it. She could copy it to her project's `.claude-plugin/` directory, but she chooses the command-line flag:

```bash
claude --plugin-dir /path/to/investment-banking
```

Her first request is the merger model. The command has the form `/merger-model [deal]`, so she describes the deal in words:

```
/merger-model Acquirer acquiring Target
```

The command generates an accretion/dilution analysis, sources and uses, and pro forma financials. It also includes sensitivity on two variables, purchase price and synergies.

A colleague on her team handles bid instructions for a different deal. For him the relevant command is `/process-letter [deal]`, which drafts bid instructions and process correspondence.

To follow both pieces of work, the analyst uses the one command that needs no argument:

```
/deal-tracker
```

It tracks live deals, milestones and action items.

The merger model then goes to a qualified reviewer. According to the repository, its agents draft analyst work product such as models and memos. They do not make investment recommendations or execute transactions, and every output is staged for human sign-off.